**When Claude browses in Auto mode, does anything besides Claude see my screen? I figured passwords were always masked.**

In Auto, automated safety checks run before most actions, both in Claude's built-in browser (the one in the desktop app) and in the Claude in Chrome extension. Those checks can see the most recent screenshot, and Anthropic can retain a copy of it as part of its record of the check.

Masking is not guaranteed. Both browsers are designed to hide some sensitive information that you enter, including passwords and credit card information, but the detection won't catch every case. Don't assume that a sensitive entry was hidden.